Keeping context intact after earlier parts of a conversation have been compacted into a summary depends on the caller of the Claude beta Messages API. The summary arrives in a response, and the application should copy the block that holds it into the `messages` of later requests to POST `/v1/messages`. This block, with the summary text in `content`, is the `compaction` block, whose schema object is `BetaCompactionBlockParam`.

```json
{
  "type": "compaction",
  "content": "SUMMARY_FROM_EARLIER_RESPONSE"
}
```